**`workspaces.archive` (Anthropic TypeScript SDK, beta)**

`client.beta.organization.workspaces.archive(workspaceID, { ...params })` archives a workspace of an organization. This beta method of the Anthropic TypeScript SDK sends POST `/v1/organizations/workspaces/{workspace_id}/archive` and returns a `BetaWorkspace`. It is one of five methods on `client.beta.organization.workspaces`, alongside `create`, `retrieve`, `update` and `list`. That resource has no `delete` method.

```ts
// POST /v1/organizations/workspaces/{workspace_id}/archive
client.beta.organization.workspaces.archive(workspaceID, { ...params })
```